**Does every Claude Managed Agents session pay the full startup cost for a GitHub repo? Ours is big, and I'm wondering whether to build my own caching layer.**

Claude Managed Agents (beta) already caches GitHub repositories. After a repository has been mounted, future sessions that use that same repository start faster.

You get the benefit by reusing the repo: list it as a `github_repository` entry in `resources` each time you create a session. For example, a nightly job might mount this resource on every run:

```python
{"type": "github_repository", "url": "https://github.com/org/repo"}
```

Later runs start more quickly because the repository is cached. The speedup is tied to using the same repository, so a session that mounts a different repo for the first time has no earlier cached copy to draw on.